`ANTHROPIC_AUTH_TOKEN` and `--auth-token-stdin` supply an auth token to the Anthropic CLI (`ant`), and they occupy second place in its credential order. First place belongs to the API key, given through `ANTHROPIC_API_KEY` or `--api-key-stdin`. Since the first match wins, the API key is checked before the token. One exception applies from `ant` 2.17.0: a request made with `--profile <name>` ignores both environment variables.